Prompt caching on Claude Opus 4.5 has three prices, each stated per million tokens (MTok).

| Operation | Price |
| :---- | :---- |
| 5-minute cache write | $6.25 / MTok |
| 1-hour cache write | $10 / MTok |
| Cache read | $0.50 / MTok |

The read price equals 10% of the $5 / MTok base input price of Claude Opus 4.5. That percentage differs by model, so it should not be assumed for every Claude model.